A grant writer at a nonprofit suspects her Claude account was accessed by someone else, but she hesitates to tell the administrator. She has months of drafts in chats and projects, and she fears that a forced logout would erase them or cost her place on the team.

The fix for her situation is "Sign out everywhere," a beta action on Claude Team and Enterprise plans, and it carries neither cost. A member who is signed out this way remains part of the organization with the same role as before, and their chats and projects are not deleted. What ends are the sign-in sessions on every device.

The administrator opens Organization settings > Members, clicks the three-dot "..." menu beside her name, and selects "Sign out everywhere." She can sign in again right afterward.